**`ANTHROPIC_SERVICE_ACCOUNT_ID` and `ANTHROPIC_WORKSPACE_ID` (Anthropic Rust SDK)**

`ANTHROPIC_SERVICE_ACCOUNT_ID` and `ANTHROPIC_WORKSPACE_ID` are optional environment variables for a workload identity in the Anthropic Rust SDK. When the builder's `build` method picks up a workload identity from the environment, their values are sent if they are set. Neither is a condition for using the workload identity. The required variables are `ANTHROPIC_FEDERATION_RULE_ID`, `ANTHROPIC_ORGANIZATION_ID` and either `ANTHROPIC_IDENTITY_TOKEN_FILE` or `ANTHROPIC_IDENTITY_TOKEN`.

```sh
export ANTHROPIC_SERVICE_ACCOUNT_ID="<service account id>"
export ANTHROPIC_WORKSPACE_ID="<workspace id>"
```